An organization that wants Claude Desktop to update less frequently can put devices on a channel that usually updates on Thursdays and typically trails the regular releases by 7 to 14 days. The cost is that features and fixes, security fixes among them, arrive later. This channel is the `staggered` value of the managed-configuration key `releaseChannel`, introduced in version 3.1623.0. Its only other value, `stable`, delivers every release as it rolls out and applies by default or when the key is unset. Linux and Microsoft Store installs are unaffected by the choice.